**`usage_report` and `SDKUsageReport`**

`usage_report`, whose type is `SDKUsageReport`, arrived in version 0.3.273 of the TypeScript Claude Agent SDK. It sits on the assistant message that delivers the result of a headless `/usage` command and contains session totals, the plan's usage rows as the server sends them, and extra usage. Version 0.3.277 then changed the rows so that each always carries `severity` and `is_active`. From that release, the report relays only rows from a live server reply, and it relays none while the usage fetch is failing.